**`BrowserStateTabEntry` fields (Claude Messages API)**

`BrowserStateTabEntry` is one entry in the `tabs` array of a `browser_state` block, which reports the caller's browser in `tool_result` content. Its `tab_id` is assigned by the caller, is unique within the inventory, and has 1 to 4096 characters. `title` and `url` describe the page shown; each may be empty and has at most 4096 characters. The boolean `active` is optional.

```json
{"tab_id": "tab-1", "title": "Example", "url": "https://example.com", "active": true}
```